# Design note: visible work in the MCP project

Several working practices of the Model Context Protocol (MCP) project keep changes and discussions where others can see them.

**Changes to repositories.** All three maintainer levels (Maintainers for individual components, Core Maintainers for overall direction, Lead Maintainers for final decisions) should follow the contribution process that external contributors follow. Direct changes to repositories are what this practice avoids. The reasons are twofold: the shared process gives insight into what a change intends, and it creates an opportunity to discuss it.

**Components nobody is assigned to.** Documentation is an example of a component without dedicated maintainers. Responsibility for such components rests with the Core Maintainers, yet the work still travels through pull requests under the standard contribution guidelines. Maintainers perform the reviews, and any significant change moves up to Core Maintainer review.

**Meetings.** Core Maintainers gather every two weeks to discuss the project and its proposals, and their notes on proposals should be published. The group also strives to meet face to face every 3 to 6 months.

**Conversation.** Interest groups, which articulate the problems MCP should address, have open chats on the public Discord server at https://discord.gg/modelcontextprotocol.

**A limit on openness.** Not every exchange is guaranteed to be public. The MCP project may use private channels for certain communications.